**Design note: what sign-in messages tell Claude Code users**

Two Claude Code releases from November 2026 adjusted what people read when they sign in or reach a limit. The changes fall into three groups according to who supplies or needs the information.

**Text from the operator.** The operator of a Claude apps gateway sometimes has something to say before a developer starts working, such as where to ask for help. Version 2.1.319 (November 6, 2026) added the optional `login_notice` gateway setting for an operator-defined message. It shows in two places: the gateway's browser verification page and the sign-in screen of Claude Code.

**Details removed or adjusted for developers.** Version 2.1.321 (November 9, 2026) stopped naming gateway settings in sign-in limit messages, both in Claude Code and on the `/device` page. The names remained in the gateway's own log. Gateway error messages began to print the gateway's address with any user name or password left out. The spend limit error switched to the reader's local time for the reset, for example "resets 4pm (America/Los_Angeles)".

**Billing facts for the user.** Claude Code can use a second sign-in, the one from `ant auth login`, and usage under it is billed to the user's Claude Console organization. If the claude.ai login ends, Claude Code can continue on that second sign-in, and billing goes to the Console organization. Version 2.1.319 added a warning for this event. For a case where the `ant auth login` sign-in is used, it also added a line at startup that names the Console organization being billed.